**Request review: a skill for the monthly board update in Claude**

In Claude, a skill is a set of instructions for one kind of work. It stores your format and checks once, and Claude applies them each time you ask for that work. You create one by describing your process in a conversation, and Claude writes the skill.

**Draft request**

> "Make a skill for my monthly board update."

**Review comments**

1. *No origin for the numbers.* Say where the notes or figures come from.
2. *No kind of artifact.* An artifact is the work that Claude builds beside the chat, so name the one you want, such as a Claude Doc or a Claude Slides deck.
3. *No reader.* State who reads the update.
4. *No checks.* Include what you would verify before sending it.

**Revised request**

> "Make a skill for my monthly board update. Pull last month's numbers from [the tool], write a one-page Claude Doc for the board, and check each number against its source before you finish."

This version answers all four comments.

**A plan note before extending it**

A doc shows numbers as they were when Claude pulled them. For figures that stay current, you would ask for a dashboard or custom artifact that reads from your connected tools. Connecting an artifact to your tools takes a paid plan (Pro, Max, Ultra, Team or Enterprise), and so does saving entries in an artifact.